If every limit in a Claude workspace's response shows `{"type": "workspace"}` in its `source` field, the request may have used the default behavior. The workspace endpoint of the Admin API's Rate Limits API leaves out inherited values by default and lists overrides alone. Values that the workspace inherits from its organization, labeled `{"type": "organization"}` in `source`, are added to the response when the request passes `include_inherited=true`.